**What does it cost to point a withheld plugin at an older version?** *A content scan took a plugin away from our members. I see `served_version_id` in the Claude Plugins API. Before I touch it, which plugins qualify and what's the catch?*

The rollback is for a plugin that is organization-owned and in a `manual` marketplace. Set `served_version_id` to an earlier version whose scan does not withhold the plugin. That version becomes the served version, the one members get, and they have the plugin back while you work on a fix.

The catch is that this pins the plugin permanently. From then on, storing a fixed version doesn't put it in front of members; it is served only when someone chooses it. Plan to set `served_version_id` again once the fix's scan reads `pass` or `warn`.